**Compartment ID in an Anthropic CMEK key policy**

A compartment ID is the identifier that stands for a Claude workspace in an AWS KMS key policy. It appears in the optional condition that restricts a customer-managed encryption key (CMEK) to specific workspaces on Claude Platform. Each workspace that should be able to use the key has its compartment ID entered in that condition, under `kms:EncryptionContext:anthropic:compartment_uuid`.